Every 50K tokens, the example desk pet in Anthropic's claude-desktop-buddy repository levels up. The ESP32 device, which lives off permission approvals and interaction with Claude, marks that level up on its screen with confetti and a bouncing pet. Of the pet's seven states, the one tied to this trigger is named `celebrate`.